A brand-copy generator is retiring a plan tier, and one furniture maker on that tier will lose a perk: its requests to Covered Models currently run through the vendor's Claude API workspace with zero data retention (ZDR), after the maker applied to Anthropic and was approved. The release checklist puts the routing change on Monday and the customer notice on Friday.

Those two items are in the wrong order. To stop offering ZDR to an end customer, the platform tells the end customer first. Then it moves their requests to the workspace with 30-day retention, the workspace that serves all end customers who aren't on ZDR.

The corrected checklist sends the notice to the furniture maker before any routing changes, and the switch of workspaces follows it.